Claude Fable 5.2 lines up with Claude Mythos 5 on four specifications: a 1M-token context, 128K max output, always-on adaptive thinking and a Claude API default effort of `high`. It departs on two. Its base price is $8 input / $40 output per million tokens, against $10 / $50. Its reliable knowledge cutoff is Jun 2026, against Jan 2026 for Claude Mythos 5, which also requires organization verification.